**What `claude --cloud` uploads, channels, and computer use have in common**

Uploading a local repository with `claude --cloud`, using channels, and running computer use from the Claude Code CLI share a dependency. So do enabling mobile push notifications through `/config`, archiving from the session picker, switching on the You should know mod, and saving a cloud-session auto-compact window from VS Code or the terminal. For people on a Claude subscription or an Anthropic API key, the effort level keyboard shortcuts belong to the group too. All of them stop working when feature-flag fetching from Anthropic is off.